**Is there a special federated client class in the Anthropic Python SDK that I should import for pods using Workload Identity Federation?**

Use the ordinary client and construct it with no arguments. It picks up `ANTHROPIC_IDENTITY_TOKEN_FILE`, `ANTHROPIC_FEDERATION_RULE_ID`, `ANTHROPIC_ORGANIZATION_ID`, `ANTHROPIC_SERVICE_ACCOUNT_ID` and `ANTHROPIC_WORKSPACE_ID` from the Kubernetes pod's environment, so those need to be in the pod spec first.

```python
import anthropic

client = anthropic.Anthropic()

message = client.messages.create(
    model="claude-opus-5-6",
    max_tokens=1024,
    messages=[{"role": "user", "content": "Hello, Claude"}],
)
print(next(block.text for block in message.content if block.type == "text"))
```

This sends one message to `claude-opus-5-6` and prints the first text block of the reply. Exchanging the pod's projected service account token for an Anthropic access token, and refreshing it later, is handled by the SDK.